Among its relationship signals, the Common Room plugin's Contact Signals guide describes two patterns of activity over time. Consistent activity across multiple channels marks a champion or a highly engaged user, which the guide calls a high-value contact. An activity spike after dormancy, meaning a burst of activity from a contact who had gone quiet, shows that something changed, and the guide says to investigate why. The partner-built plugin sits in Anthropic's knowledge-work-plugins repository.